**Running a tool with arguments you choose**

Omar runs a tabletop gaming club and built a dice roller for Claude over a weekend. He wants to try three 20-sided dice directly and see the raw text his handler returns, with no prompt involved.

His roller is an MCP server, a program that gives Claude tools, written in JavaScript with the MCP TypeScript SDK. When Claude uses a tool, it sends `tools/call`, whose params carry the tool's `name` and `arguments`. Omar sends that request himself while the server runs:

```bash
curl -sS -X POST http://localhost:3000/mcp \
  -H 'Content-Type: application/json' \
  -H 'Accept: application/json, text/event-stream' \
  -d '{"jsonrpc":"2.0","id":3,"method":"tools/call","params":{"name":"roll_dice","arguments":{"sides":20,"count":3}}}'
```

The reply is a server-sent event whose `data` line carries the handler's `content`. The rolls are random, so his numbers will differ:

```text
event: message
data: {"result":{"content":[{"type":"text","text":"Rolled 3d20: [16, 10, 20] total=46"}]},"jsonrpc":"2.0","id":3}
```